**Q: I thought every folder tool in Papermark's Claude plugin was a data room folder tool. Are there any plain document or folder tools?**

There are, so that belief is off. Alongside tools such as `create_dataroom_folder`, the Papermark plugin in the Claude marketplace lists folder tools with no "dataroom" in their names: `create_folder`, `get_folder` and `delete_folder`. For documents, its tools include `get_document` and `delete_document`. Versions of a document have two tools of their own, `add_document_version` and `get_document_version`, which match the listing's statement that you can upload new versions of documents through natural-language requests to Claude.